**`file_name` and the other `file` fields on a replacement (Inference hooks)**

`file_name` holds the stored file's name when an upload replaces a stored file. The remaining fields of the `file` object (`media_type`, `size_bytes`, `sensitivity_labels`, and `content`) describe the new file. These fields are in the file frame, the request that Inference hooks sends to a Claude Enterprise organization's AI security server for an upload covered by a file check (beta). No part of the frame indicates whether the upload is a replacement or a new one.